Setting up laptops for new hires, Naveen lets Claude Code check which tool versions are installed. Listing every program seemed tedious, so he wrote one allow rule: `Bash(* --version)`.

A `*` at the start of a Claude Code Bash rule stands in for the program itself, so any program matches. The rule covers `node --version`, as he intended. It also covers `bash -c 'echo hi' --version`, because the wildcard matches any text, spaces included, ahead of the final flag. Meanwhile the short form `node -v` isn't matched.

Claude Code treats the words before the first `*` as the limit of a rule, and this rule has none. Naveen can tighten things by writing rules with no wildcard, such as `Bash(node --version)`, since a rule without `*` matches one exact command.